**`updated_at.gte` in a four-step sync loop**

`updated_at.gte` returns local sessions (Claude Enterprise sessions on users' machines) whose last inference call is at or after a given time. A Compliance API sync uses it in four steps: list with the bound a few minutes before the previous run's start, deduplicate sessions on `id`, re-fetch their transcripts, and deduplicate messages on `id`. Skipping the overlap silently and permanently drops any session whose final call was still indexing then. For a previous run that began at 06:00 UTC:

```bash
curl --fail-with-body -sS -G \
  "https://api.anthropic.com/v1/compliance/apps/sessions/local" \
  -H "x-api-key: $ANTHROPIC_COMPLIANCE_ACCESS_KEY" \
  -H "anthropic-version: 2026-10-21" \
  --data-urlencode "updated_at.gte=2026-07-10T05:55:00Z" \
  --data-urlencode "limit=100"
```